A note explaining what changed in a Plugin update can be attached to the upload, so that it shows in the version history in claude.ai. The text may run to 5,000 characters and is kept with the version; skipping it is allowed, in which case the response reports null. In the Claude Plugins API, Claude Enterprise organizations send this text in the `release_notes` form field of Create Plugin Version (`POST /v1/organizations/plugins/{plugin_id}/versions`). Neither Claude Platform (Claude Console) organizations nor organizations with HIPAA readiness enabled have access.